**Two edits for multiagent roster entries in Go**

Creating an agent or advisor entry for a beta Managed Agents multiagent roster may need two changes on Claude Go SDK v2, which targets API version `2026-10-21`. First, remove the `type_` argument. Second, match the name to your release. The latest version renamed the union fields to `OfBetaManagedAgentsAgent` and `OfBetaManagedAgentsAdvisor`, and the constructors followed, dropping their final `s`. Earlier v2 versions still spell them `BetaManagedAgentsMultiagentRosterEntryParamsOfBetaManagedAgentsAgents` and `BetaManagedAgentsMultiagentRosterEntryParamsOfBetaManagedAgentsAdvisors`.